Patrick Pretorius sets an objective for Claude Code, kicks off a lengthy background job the objective depends on, and goes to lunch. Before, the session would sit there until he came back and nudged it.

Claude Code 2.1.236 changed how `/goal` handles this. When a session is idle and its goal is parked behind long-running background work, it now checks in automatically after 30 minutes, without waiting for the user to return. Later check-ins come at 1h and 2h.

Patrick does not have to switch anything on. He sets his objective with `/goal` as usual, and on 2.1.236 the session checks in on that schedule while the background work holds the goal up, whether or not he is at his desk.